Does moving URL-reading work from regular Messages API requests into batches change the price of the fetch calls? On Claude Platform it does not: those tool calls are priced identically in both places. A team that summarizes a list of linked articles, for example, can keep the `web_fetch` tool in its requests when it submits them through the Message Batches API.